**Q: I'm building a research assistant on Claude with tools, fixed instructions, retrieved documents and a running chat. Those all change at different rates. Can I cache them as separate pieces?**

Yes. Claude prompt caching gives a Messages API request four cache breakpoints, each set by placing `cache_control` on a block, and your design can use all four:

1. Tool definitions.
2. Reusable static instructions in the system prompt, which rarely change between requests.
3. The knowledge base documents you retrieve for RAG (retrieval-augmented generation).
4. The conversation history, cached incrementally as the chat progresses.

One detail matters for the order: a change in a segment invalidates that segment and everything after it, while earlier segments stay valid.